# Predict the outcome: six `ant apply` scenarios

`ant apply` is the `ant` CLI command that keeps Claude API resources in sync with files and tracks them in a lockfile, `claude-lock.json`. Decide what happens in each case before reading the answer.

**1. The installed CLI is 1.32.0 and the project has a file in `vaults/`.**
The CLI is too old for that file. The command itself needs 1.30.0 or later, but vault files need 1.34.0 or later.

**2. On 1.34.0, an agent lists `./reviewer.md` under `multiagent.subagents.predefined_agents`.**
An upgrade is required. A path there, or under `multiagent.workflows.predefined_agents`, needs 1.40.0 or later.

**3. A vault Markdown file has `display_name` in its frontmatter and a sentence of prose below.**
It is refused. Markdown prose needs a text field to fill: `system` for an agent, `description` for an environment or memory store, the session-starting message for a deployment. A vault has only `display_name` and optional `metadata`.

**4. Someone changes an agent without touching the repository.**
`ant apply` detects it by comparing the version recorded in the lockfile with the agent's current version. Skills are checked the same way.

**5. Someone changes a memory store outside the files.**
The check here uses the `updated_at` timestamp kept in `stamp`, as it does for all kinds except agents and skills. An edit to the file itself would be caught through `hash`, the fingerprint of what was last sent.

**6. You edit an agent file and run `ant apply --dry-run .`.**
Nothing changes. The detailed plan prints, with a field-by-field diff for the update and the fields of any new resource, and the command exits. Answering `d` at the interactive approval prompt shows those details too.